A teaching assistant preparing the road trip planner quickstart from anthropics/claude-quickstarts for a class has just signed up for the National Park Service and Windy keys, and considers pasting them into a config file to save a step. The project's CLAUDE.md forbids it. Secrets reach the vault through the heredocs in `agents/setup.sh`, the inline blocks of text the script feeds to a command, and nowhere else. A vendor key must never be written into a YAML file or an agent file, because `ant apply` sends those files whole. Passing a key as a CLI flag is also ruled out. Running `./agents/setup.sh` adds the two keys to the vault as credentials, skipping any the vault already holds.